**Three teams at my company use Claude's code execution tool. Does each team get its own 1,550 free hours?**

No, the allowance belongs to the organization: 1,550 free hours per month, which your three teams draw on together if they sit in one organization. Past that amount, usage costs $0.05 USD per hour, per container. An organization that used 1,650 hours in a month would pay for the extra 100 hours, which comes to $5. Execution time has a 5-minute minimum, so very short runs use more of the allowance than their actual run time suggests. These time-based charges apply only to Claude API requests that include neither `web_search_20260209` nor `web_fetch_20260209` (or later versions). With one of those web tools present, you pay only for tokens.